**Design note: contextual retrieval for a high-volume knowledge base assistant**

*Situation.* A team wants Claude to answer questions over an internal company knowledge base using Retrieval Augmented Generation (RAG). Query volume will be high and the budget is tight. The design follows the Claude Cookbook guide "Enhancing RAG with contextual retrieval" (September 13, 2024).

*Does a method shown on code fit prose?* The guide demonstrates Contextual Embeddings, Contextual BM25 and reranking on codebases, but the methods are not limited to code. Internal company knowledge bases are among the other data types they apply to, along with financial and legal content and educational content.

*Chosen technique.* The team starts with contextual embeddings alone, meaning that each chunk receives generated context before it is embedded. This is the guide's recommendation for high-volume, cost-sensitive use, and the option it rates as the best performance-to-cost ratio for most production RAG systems. On the guide's codebase evaluation it reached 92% Pass@10, the rate at which the correct chunk was in the top 10 results.

*Cost shape.* Spending happens once, when documents are ingested, and there are no per-query costs. As a reference point, ingesting the guide's dataset of 9 codebases cost about $3 with prompt caching in use. That figure belongs to that dataset and assumes caching.

*Deferred options.* Hybrid search and reranking stay out of the first release. They become worthwhile if another 2-3 percentage points of precision are needed and the team can afford the added infrastructure or query costs.

*Deployment.* On AWS, the starting point is the Lambda function in `contextual-rag-lambda-function`. A team on GCP would instead spin up its own Cloud Run instance built on a similar pattern.